**My finances are tangled: several accounts, Roth conversion questions, taxes that depend on withdrawals. Is there a setting in Claude I should change for something like this?**

There is an optional one. When a financial analysis involves complex, interdependent variables, you can raise the effort level, which is found in Claude's model menu.

It isn't a requirement for stress-testing a financial plan with Claude Opus 5.5. What the task does require is your documents: tax returns, investment account statements, Social Security benefit estimates and a monthly expense breakdown. Raising the effort level is an extra step for cases like yours, where many variables depend on one another.